A bookkeeper at a crypto gaming studio receives a spreadsheet of wallets from the engineering team. Its headers are the team's own invention, and none of them says "address". He uploads the file anyway to get the wallets into Tres Finance.

In the TRES Finance plugin for Claude Code, the tres-wallets-upload skill onboards wallets from CSV or Excel files. It expects a column called `address` (or its alias `identifier`), and it normalises header names by ignoring case, stripping spaces and accepting aliases. When an uploaded CSV has no `address` column, the skill tells Claude to ask the user to map which column contains the wallet address.

The bookkeeper's part is to answer that question by naming the column that holds the addresses. The skill leaves that mapping to him, the person who uploaded the file.